**Labeling a query dataset in one call**

Moving cell type annotations from an annotated reference to an unannotated query can be done with a single function call that hands back the labeled query AnnData, the scANVI model trained on the reference and the scANVI model fitted to the query. Unless overridden, it uses `cell_type_key="cell_type"`, `batch_key=None`, `n_top_genes=3000` and `confidence_threshold=0.5`.

```python
adata_annotated, ref_model, query_model = transfer_labels(
    adata_ref,
    adata_query,
    cell_type_key="cell_type"
)
```

The function, `transfer_labels`, is defined as the complete pipeline of the scvi-tools skill's label transfer reference in Anthropic's bio-research plugin (knowledge-work-plugins repository).